Before writing any application code, a platform engineer named Aisha wants a quick terminal check that her credentials can read a role's permissions. She has a compliance API key, the organization's UUID and the role's ID.

One curl command against the Claude API's List Compliance Role Permissions endpoint is enough. She sets the shell variables `ORG_UUID`, `ROLE_ID` and `ANTHROPIC_COMPLIANCE_API_KEY`, then runs:

```bash
curl https://api.anthropic.com/v1/compliance/organizations/$ORG_UUID/roles/$ROLE_ID/permissions \
    -H 'anthropic-version: 2026-10-21' \
    -H "Authorization: Bearer $ANTHROPIC_COMPLIANCE_API_KEY"
```

The first header sets `anthropic-version` to `2026-10-21`. The second sends the compliance API key as a Bearer token in the `Authorization` header. A 200 response brings back the role's permissions in a `data` array.